**What did Zingage say it learned about writing instructions for its agents?**

Zingage CEO Victor Hunt said the bottleneck moved from the model to what the company told it. In Anthropic's case study on Zingage, which builds home care coordination agents on Claude, he put it this way: "When the underlying reasoning is strong, the weakest link quickly becomes the instructions you give it." The consequence for his team was better documentation. "That pushed us to get much more rigorous about how we document workflows and edge cases, which ultimately made the whole system better," Hunt said.